The write guard in Claude for Manufacturing, as stated in the plugin's `approval-gates.md` file, says that no skill writes to NetSuite, Infor M3, SharePoint, Outlook, Teams, Slack or Fusion. This holds with approval or without it. A write is allowed through a write path that a `custom-connector` engagement explicitly granted. For Infor M3, the guard means no call outside the read table in `erp-connectors.md`. Fusion also has one narrow exception, for creating new documents.